A protocol writer at a small biotech has her study design and dosing drafted, but nothing yet on who must be told, and how fast, when a participant gets sick. She also wonders how long that material should run.

Anthropic's clinical-trial-protocol skill, a Claude Code skill in the anthropics/healthcare repository, covers this in its Step 4 operations subskill, `04-protocol-operations.md`. That file tells Claude to generate five reporting subsections with target lengths:

- 8.3.5 Adverse Event Reporting, about 50 lines
- 8.3.6 Serious Adverse Event Reporting, 80 lines
- 8.3.7 Reporting Events to Participants, 30 lines
- 8.3.8 Events of Special Interest, 30 lines
- 8.3.9 Reporting of Pregnancy, 40 lines

What she receives is a preliminary protocol only. It is not approval from the FDA or an institutional review board (IRB), and it is not medical, legal or regulatory advice.